"Enterprise Readiness: A CISO's Guide to Deploying Claude" is an on-demand webinar from Anthropic. In it, Dor Fledel (Product at Anthropic) and Belinda Neal (Managing Director for Financial Services at Anthropic) walk through what a successful enterprise rollout of Claude looks like. The webinar addresses two kinds of organization: those standing up Claude Enterprise for the first time, and those expanding from chat into Claude Code and agentic workflows.